**A tag list that pops in complete**

In a live preview of Claude's streamed JSON, a list of tags may show up whole with no gradual build. Lists of strings or numbers can be delivered that way. So can strings constrained by `pattern`, `format`, `const`, or `enum`. On Claude Models on Google Cloud (Google managed) and on Amazon Bedrock, every long string is a candidate for single-piece arrival. These are recognized delivery cases for JSON outputs, the feature set by `output_config.format`.